Two doors will be opened by coding agents, in one product leader's forecast: multiplied development speed with improved code quality, and more pleasant, fun coding as developers are helped toward better creative solutions. His company regards autonomous agents as a complement to the traditional IDE that can raise end-to-end developer productivity. The speaker was Andrew Zakonov, a product leader of the Junie agent at JetBrains.